Revoking a certificate authority (CA) has no grace period on a Claude Enterprise MCP tunnel. Each install (one cluster's or host's copy of the tunnel stack) that still uses that CA begins failing requests immediately. The failures continue until an Owner adds the CA again or you replace it. An added Docker Compose host is affected too, because it uses its first host's CA.